An icon-design tool asks a model to draw small vector logos, and the developer wants a gallery of them beside their eval scores. Pasting each `<svg>` element inline looks like the simplest route, since it is just text.

That route makes model output part of the page's own markup. On a custom page for a Claude hillclimb or eval, written alongside the builder's `report.html`, model output is data and never markup. Model-written SVG is therefore shown only as an `<img>`. These pages also carry a content security policy with `img-src data:`, under which images are inlined as `data:` URIs, so the logo is encoded into the `src`:

```html
<img src="data:image/svg+xml;base64,..." alt="generated logo">
```

Any case id or label used in `alt` passes through the page's escape function like every other attribute value.